**Where to set models, folders, and tool policy for Claude Desktop 3P**

Allowed folders and hosts, permission modes, tool policy, and the built-in browser share one page in the Enterprise Admin Console. So do Unified Claude and Code, Design and Slides, skill scanning, users' own skills and plugins, organization instructions, and **Claude.ai data import**. That page is **Capabilities**.

Models, cost-estimate rates, request headers, authentication, **Desktop sign-in**, and the choice of inference provider are grouped elsewhere, on the page named **Connection**.